**Comparison: check-sale-profit and price-change-check**

Sale & Profit Check for Etsy is a Claude marketplace plugin made up of a Makebox connector, which connects to mcp.makebox.ai, and five skills. A skill is a component intended for one type of seller request. The five are check-sale-profit, choose-sale-dates, find-discount-limit, price-change-check and profit-by-listing. Two of them, check-sale-profit and price-change-check, both show how a different price affects an Etsy seller's profit, but they answer different questions.

| | check-sale-profit | price-change-check |
|---|---|---|
| What changes | An Etsy sale or discount is applied | An Etsy price is raised or lowered |
| What it checks | The effect on profit after Etsy fees and costs, for one or many listings | The effect on profit per sale, and how many fewer sales would still earn the same |
| When it is meant to be used | Before a seller runs a sale, a Black Friday promotion or a coupon | When a seller asks whether to raise prices or what a price increase brings |

The first difference is direction. The check-sale-profit skill concerns reductions, since its subject is a sale or a discount. The price-change-check skill covers movement either way, upward or downward.

The second difference is the result. A seller preparing a coupon gets from check-sale-profit the discount's effect on profit across the listings checked. A seller weighing a higher price gets from price-change-check the change in profit per sale, together with how many fewer sales would bring in the same earnings.